Anthropic's `fraud-detection` skill in anthropics/healthcare needs three inputs. The first is the payer's claims in `corpus.duckdb`, laid out in a canonical 6-table schema that `claims-schema.sql` defines; the skill notes that without this, nothing else matters. The second is the quarter, such as `2026q3`, which picks the NCCI/PFS rule set that findings are cited against. The third is the line of business, either `medicare` or `medicaid`.